**Q: Where does regulatory-legal keep track of who owns each policy and who handles a gap once one turns up?**

Two sections of the profile in the regulatory-legal plugin (from Anthropic's claude-for-legal repository) hold that information.

The policy library section records the internal policies that the library indexes, the path to each one, and an owner per policy.

The gap response process section covers what happens when the plugin surfaces a gap between a regulation and your policies. It records who triages, the SLA (service-level agreement) for each severity, and the downstream owners, which are policy, product and training.

Both sections appear with their current values when you run `/regulatory-legal:customize`, and you can update either of them there.